A correctly formed `owner/repo#123` mention can remain unclickable in Claude Code because of where your own repository is hosted. Claude Code chooses the link's host from your git remote, and for certain hosts it builds no link and leaves the reference as ordinary text. The hosts treated this way in an interactive session are bitbucket.org, codeberg.org and gitea.com.